Apart from a set of per-feature exceptions, a developer who reaches Claude through AWS can work with the same API surface as the first-party Claude API, with no lag between the two. That same-day parity exists because the operator is Anthropic. The service with this property is Claude Platform on AWS. Because exceptions are decided feature by feature, parity is the general rule, and any single feature still deserves an availability check.